Developers who want to understand how a Zoom Meeting SDK integration is structured in an Electron app, and who are not looking for a one-click install script, are the audience for one file in the partner-built Zoom plugin for Claude. That file outlines what must be in place beforehand, which pieces to build and which security rules to follow. It is titled Setup Guide and belongs to the Electron examples of the meeting-sdk skill, in Anthropic's knowledge-work-plugins repository on GitHub.